**My understanding is that updating an organization webhook endpoint in the Claude API is a partial update, so I can send just the one field I want to change. Is that right?**

Yes. In the Claude API's beta Organization endpoints, you update an organization webhook endpoint with a `POST` to its own path:

```
POST /v1/organizations/webhooks/{webhook_endpoint_id}
```

Only the fields that the request sends are changed. A field left out of the request keeps its current value, so there is no need to resend the rest of the endpoint's fields when you edit one of them. Note that the method for this update is `POST`, and the same path takes `GET` to retrieve the endpoint and `DELETE` to delete it.